Where should the agent run? That question stalls a researcher building a river-level analysis tool in TypeScript. She wants network access kept limited, with package managers and MCP servers still allowed.

Claude Managed Agents handles this with an environment, created through the beta namespace of the Anthropic TypeScript SDK. A cloud environment with limited networking and both allowances switched on looks like this:

```typescript
const environment = await client.beta.environments.create({
  name: "my-dev-env",
  config: {
    type: "cloud",
    networking: { type: "limited", allow_package_managers: true, allow_mcp_servers: true },
  },
});
console.log(environment.id); // env_...
```

The returned `environment.id` begins with `env_`. She keeps that value and supplies it as `environment_id` whenever she calls `client.beta.sessions.create`. Creating the environment in code suits cases where provisioning must be programmatic; otherwise the recommended route is a version-controlled file synced with the `ant apply` CLI command.